Exporting channel numbers from a marketing tool and uploading them to a chat is a step that can be skipped. If Claude is linked to the tool, for example HubSpot, it can look those numbers up directly. The feature that makes this link is called a connector. What Claude can reach through it matches what you can reach, because Claude works through your account in every tool you connect.